**I'm on Windows and Claude Desktop can't connect over SSH. I was going to test the same host from Git Bash to check whether the app is at fault. Is that a fair test?**

No, use PowerShell. On Windows, Claude Desktop doesn't use the `ssh` in Git Bash or WSL, so a test there exercises a different `ssh` than the app does.

The idea itself is right: running `ssh` in a terminal on your computer shows whether the connection also fails outside Desktop. Open **View details** in the error first. If an `ssh` command appears there, run that command. If none appears, build the command yourself from the key, port and host values in the connection's settings.